**If we turn on write for a Claude Enterprise connector, what actually changes, and who carries the risk?**

A connector links Claude to another application, and once a group has write access to it, Claude can change that system on members' behalf. It can file a ticket, edit a page or create an entry. Acting as the member, with that member's permissions in the connected service, it can also overwrite information. In Cowork, a member still confirms each write unless the setting Allow "Always allow" for connector tools is on.

The risk sits with the risk owner who accepted the grant. That is the person your organization named to own data risk, whose sign-off comes before write access is given.